Can an agent be limited to a handful of reference sites when it researches a question? In Anthropic's managed agent harness it can, through an optional allowlist of domains. The opposite control, a blocklist, shuts out the domains that you name. Either restriction applies to the built-in tools that search the web and bring back content from URLs, known in Claude Managed Agents (beta) as web search and fetch.